**Playground: name, address and contents**

Playground is the name that Workbench took in the Claude Console on August 18, 2026. It is found at platform.claude.com/playground and was meant to help developers understand the API and build with it. Every Messages API parameter is supported. Templates demonstrate API features, code execution and web search among them, and each run shows the full SDK request together with the API response.